**Where `headersHelper` runs for plugin, project and local-scope servers**

In Claude Code, `headersHelper` is a command that produces dynamic headers for a Model Context Protocol (MCP) server when the connection is made. If a plugin provides the server, the helper executes in that plugin's root directory. If the server is declared in a project `.mcp.json` file or at local scope, the helper executes in the project directory where the server is declared. Relative paths inside the command resolve against whichever of those two directories applies.